**If a teammate publishes a new version of an artifact while my local Claude Code session is watching it, Claude wakes up and responds right away, doesn't it?**

Not from Claude Code 2.1.274 onward. In local sessions, a new artifact version published elsewhere no longer starts a turn. Claude finds out about the new version from a later result of the Artifact tool. The same release improved publishing for this situation: when a publish is built on an older version, Claude Code stops it before it is sent and supplies the newer page to merge. So your teammate's update won't trigger a turn in your session, and a stale publish from your side is halted.